`budget_tokens` belongs to Claude's thinking configuration in extended mode, along with the thinking mode itself. That configuration is rendered into the prompt, so changing it always invalidates message blocks held by prompt caching. The effect on the tools and system caches is model-specific: they are invalidated too on models that render the configuration ahead of them.